**Q: Going by the name, I figured single-agent-loop-kit would get rid of every subagent in its support-desk example. Did anything survive?**

One subagent was left untouched. The support-desk example plan in Anthropic's single-agent-loop-kit repository gave the `claims` subagent the verdict `keep` and kept the handoff to it, including `handoff_to_claims` and `ClaimsSession`. In the sample scenario an outside insurer, Harbor Mutual, runs the claims agent and owns its prompt, and the contract requires the claim transcript to be the customer's own conversation with that insurer's agent. The plan cites `subagents.py:62-65` as evidence, rates its confidence in the verdict as high, and notes that the claims agent is multi-turn with the user. Separately, `diagnostics` was set to continue as a tool called by the main agent.